**Setting a field to `nil` in the Anthropic Ruby SDK is the same as leaving it out, right?**

No. `BaseModel#to_h` and request hashes keep a key if it was ever set, so an explicitly assigned `nil` is serialized as `null`, and the API treats `null` differently from an omitted key. The anthropic-sdk-ruby CLAUDE.md gives contributors two rules for this. Build hashes without the keys you don't mean to send. And when applying overrides, do it delete-on-nil, meaning a `nil` override removes the key, rather than with `Hash#merge`, which would leave the key in place with a `nil` value.